The file `slide-templates.md` is the content mapping reference in the pitch-deck skill of the Pitch Agent plugin, in Anthropic's anthropics/financial-services GitHub repository. It describes a competitive landscape slide as typically holding four kinds of content: a comparison table with competitors as columns, rows for features or capabilities, rows for financial metrics (revenue, growth and market share, if available), and key observations or positioning notes. These are typical areas rather than requirements, and a given template's actual structure takes precedence.